**Q: Quick check before I wire up my join call in Zoom's Component View: the meeting password field is just `password`, no capital letters, right?**

Right. In Zoom Meeting SDK Web Component View, the parameter you pass to `client.join()` for the meeting password is spelled `password`, entirely in lowercase. The Component View skill in the partner-built Zoom plugin for Claude calls this out both in its overview table and in a code comment. A join call looks like this:

```javascript
await client.join({
  signature: signature,
  sdkKey: sdkKey,
  meetingNumber: meetingNumber,
  userName: userName,
  password: password,  // lowercase!
  userEmail: userEmail,
});
```

The value is a string, and it is required when the meeting has a password set.